`end_turn` can be the stop reason of a finished Claude Messages API response in which web search was called directly, meaning not from code execution. The `usage` object of such a response reports tokens and the number of search requests:

```json
{
  "usage": {
    "input_tokens": 6039,
    "output_tokens": 931,
    "server_tool_use": {"web_search_requests": 1}
  },
  "stop_reason": "end_turn"
}
```

The search terms are recorded elsewhere, in `input.query` of the `server_tool_use` block named `web_search`.